Claude Slides is a dedicated starting point for making slide decks with Claude. It exists because decks became one of the most common things people made with Claude Design, Anthropic's tool for visual communication. According to Nate Parrott, who built Claude Design, a user can ask for Claude Slides in any conversation with Claude or start it from the Artifacts tab.